# Design note: shutting down `claude -p` under a process supervisor

**Context.** A supervisor launches Claude Code non-interactively with `claude -p` and sometimes needs to stop it mid-run.

**What SIGTERM does.** Whether it comes from `kill` or from the supervisor, SIGTERM makes Claude Code exit with code 143. The turn in progress stays unfinished, and no result is recorded for it. Shutdown proceeds in this order:

1. Claude Code terminates the process tree of any Bash command still running and records that command as killed in the session.
2. `SessionEnd` hooks run.
3. The process exits.

During this sequence no new tool call starts, no new model request is sent, and `SessionEnd` is the only hook that runs.

**Permission prompts.** A run that is waiting for an answer to a permission prompt ends differently depending on how it is closed. SIGTERM sent to the process leaves the prompt unanswered. Closing the session through the Agent SDK ends Claude Code's input before any signal is sent, and Claude Code cancels the prompt as soon as that input ends.

**Decisions.**

- When the turn should end properly, the supervisor sends SIGINT, or the program calls the Agent SDK's `interrupt()`, before stopping the process.
- Cleanup that has to happen after SIGTERM belongs in a `SessionEnd` hook, since other hooks don't run while exiting.
- On resume, Claude Code by default leaves the interrupted turn as it is and lets the next prompt drive the conversation. Jobs that should pick the interrupted turn back up are resumed with `CLAUDE_CODE_RESUME_INTERRUPTED_TURN=1` set.